Routine work suits a smaller model, while a genuinely hard or ambiguous problem justifies a larger one. The reasoning behind this rule is that the model's price multiplies all other token costs in a session, and a bigger model works harder on tokens going in as well as tokens coming out. Lydia Hallie gives the rule for Claude Code users in Anthropic's August 2026 article "Maximizing the value of your Claude Code sessions."